GDPR, the General Data Protection Regulation, is summarized in the `compliance-check` skill of Anthropic's Legal Productivity Plugin. The skill states its scope this way: the regulation applies to processing of personal data of individuals in the EU/EEA, regardless of where the organization doing the processing is located. The skill notes that it does not give legal advice and that current requirements should be verified with authoritative sources.